# Forks and returns: control flow in Agent Skill instructions

Instructions in an Agent Skill's `SKILL.md` need not run in a straight line. Claude can be directed to fork by task type or to return to an earlier step.

## Forks

Among three common authoring patterns, the template pattern provides an output format and the examples pattern provides input/output pairs. The third, the conditional workflow, leads Claude through decision points. Its first step classifies the task:

```markdown
1. Determine the modification type:

   **Creating new content?** → Follow "Creation workflow" below
   **Editing existing content?** → Follow "Editing workflow" below
```

In this document modification example, creation uses the docx-js library, builds from scratch and exports to .docx format. Editing unpacks the existing document, changes its XML, validates after every change and repacks at the end. Once workflows grow large or complicated, with many steps, an author should consider placing them in separate files, with Claude told which to read for the task at hand.

## Returns

A return sends Claude back to a check. An example editing Skill runs `python ooxml/scripts/validate.py unpacked_dir/` right after changes to `word/document.xml`. On failure, Claude reviews the error message carefully, corrects the XML and validates once more, which catches errors early.

Prose work can loop too. An example content review Skill has Claude draft according to `STYLE_GUIDE.md`, then check that terminology is consistent, examples follow the standard format and all required sections exist. Any issue is noted with a specific section reference, the content is revised, and the checklist is reviewed again. Claude proceeds only when every requirement is met, and then finalizes and saves the document.